**Does your code ever change messages it has already sent?**

That question sorts tool-calling loops on the Claude API into two groups. A loop that only appends new messages and resends everything can leave budget tracking to the server. A loop that swaps earlier messages for a summary, or otherwise rewrites them, has to report how much allowance is left. The field for that report is `remaining`, inside `output_config.task_budget`, and only the second group sends it. It belongs to task budgets, the advisory per-loop token allowance in beta under `task-budgets-2026-03-13`. When the field is absent, it defaults to `total`.